**Q: After our eval plateaued, a teammate said that we should halt all content edits on the Claude app. Are there any failures where adding content is still the right call?**

A: Yes, one kind. When a Claude API eval hill-climb (`/claude-api hillclimb`) stalls, the remaining failures are sorted by root cause, and one bucket is called "artifact gap." The artifact is the content being tuned, and a gap means that the model never had the fact it needed. You can recognize it in the transcript, which shows the model guessing or searching for the missing information. These failures are what the normal analyze, apply, run loop is built to fix, so keep iterating on them. Check first that the fact is truly absent: if it exists in the artifact and the model didn't reach it, the failure is structural and calls for reorganizing.